A dropdown in a community-sports newsletter tool lets editors pick a Claude model, and a small label beside it shows how large the prompt will be before anything is sent. The developer needs to know for which choices that label can work.

The label relies on token counting, which returns the number of input tokens in a message ahead of the real request. It is available on select models, and the platform decides which. For the Messages API, six platforms cover all models: the Claude API, Amazon Bedrock, Claude Platform on AWS, Claude Models on Google Cloud (Anthropic managed), Claude Models on Google Cloud (Google managed) and Microsoft Foundry. Amazon Bedrock (bedrock-runtime) covers four, through Amazon Bedrock's `CountTokens` API: Claude Opus 4.6, Claude Opus 4.5, Claude Sonnet 4.6 and Claude Haiku 4.5. On that platform, the label should be hidden for any other model.